**Checking how long a Claude model stays available**

Planning a move between models, such as from Claude Mythos 5.1 to Claude Mythos 5.2 (the current Mythos model), depends on knowing where the older model stands in its lifecycle and what Anthropic has committed to about retiring it. Claude Mythos 5.1, released September 1, 2026, retires no sooner than September 1, 2027. Status and retirement information of this kind is listed for each Claude model on Claude Platform's "Model deprecations" page: https://platform.claude.com/docs/en/about-claude/model-deprecations.